Ben's team at a food delivery startup has dozens of passing tests for how their app calls the orders API, yet he suspects whole parts of that API are never touched by them. He wants a list of gaps. The pact-coverage skill in Swagger Contract Testing, a Claude marketplace plugin, runs a coverage check aimed at this question. It looks at existing Pact consumer tests, the tests written from the side that calls the API, and finds what they do not exercise. The check covers four things: API operations, status codes, request body required fields and response body required fields. Ben can use the result to see, for example, which status codes his consumer tests never exercise.